`environments->list()` is called with empty parentheses in the Claude PHP SDK and lists Claude Managed Agents environments, the objects that a session points to through `environmentID:`. Its companion, `environments->retrieve()`, accepts one environment ID and returns that single environment. Both methods belong to the beta part of the client, so each call starts with `$client->beta`.

```php
$environments = $client->beta->environments->list();
$env = $client->beta->environments->retrieve($environment->id);
```